**Is caching pointless for asynchronous Claude requests?**

*I've always skipped prompt caching in batches, assuming it's only for live chat. My product-description batch puts the same style guide at the start of every request. Am I missing something?*

You are missing a possible saving. Prompt caching works with the Message Batches API, Claude Platform's API for asynchronous bulk Messages requests. When requests in a batch share a prompt prefix, meaning identical content at the beginning of the prompt, caching that prefix can reduce cost and latency. Your style guide is that kind of shared prefix.

Expect less predictability than a guarantee would give. Batch requests can be processed concurrently and in any order, so cache hits are provided on a best-effort basis, and some requests may not hit the cache.